Sofia operates an MCP server for a logistics company, backed by a database whose writes take a moment to become visible. Clients receive a job identifier, look it up immediately, find nothing, and have started adding retry loops to cope.

The fix belongs on her server. The MCP Tasks Extension, set out in SEP-2663 (created 2026-04-27, Final; later changes live in the current MCP specification), lets a server answer `tools/call` with a `CreateTaskResult`, a handle for asynchronous work. The server MUST NOT return it until the task is durably created, meaning a `tasks/get` for the returned `taskId` would resolve. In eventually-consistent environments like Sofia's, the server MUST wait for consistency before responding.

Once her server confirms that the task is readable before replying, clients no longer need to poll speculatively to find out whether the task exists.